Code that keeps running as before, yet no longer matches the library's type annotations, can be the outcome of a minor release of the Anthropic Python SDK. The `anthropic` package generally follows Semantic Versioning (SemVer), but it permits a backward-incompatible change in a minor version if runtime behavior is not broken and nothing beyond the types is affected. This allowance is the SDK's exception for changes that only affect static types.